**We've got one service on Claude Opus 5 and another on Claude Sonnet 5, and want both on Claude Opus 5.6. Is it the same work for each?**

The code changes overlap, but the price moves in opposite directions. Among other changes, both services lose the ability to disable thinking and the ability to force a tool call, since Claude Opus 5.6 allows neither. Both also land on a lower default effort, which affects requests that set no effort level.

On cost, the Claude Opus 5 service gets cheaper per token, because Claude Opus 5.6 costs less per token than Claude Opus 5. The Claude Sonnet 5 service pays more, because Claude Opus 5.6 has higher input and output prices than Claude Sonnet 5.